`inferenceModels` is a required configuration key when deploying Claude Desktop on 3P with Google Cloud's Agent Platform (formerly Vertex AI). An administrator sets it to a list of publisher model IDs, and `claude-sonnet-5` is an example of such an ID. The key must be set in addition to the Google Cloud authentication settings, such as `inferenceVertexCredentialsFile`.